# Decision Guide: Choosing an Agent in StoreConnect Agent Skills

StoreConnect Agent Skills is a Claude marketplace plugin of portable skills and specialist agents for building, reviewing and operating StoreConnect storefronts and point of sale (POS). It has five agents, and the kind of work decides which one fits.

**Is the job a new store or a major redesign?** Use `sc-store-designer`. It plans StoreConnect builds and redesigns, coordinates the content, data, theme and quality work, and defines a safe implementation sequence.

**Does the job involve writing storefront theme or frontend code?** That work belongs to `sc-theme-developer`, which implements StoreConnect Liquid templates, theme assets, forms, components, controllers and styling.

**Are records the thing to be changed?** Choose `sc-salesforce-manager` for data operations on store content, catalog, theme and configuration. It manages StoreConnect records and their relationships, working either through connected StoreConnect tools or through Salesforce data tooling.

**Is it point-of-sale work?** The agent for this is `sc-pos-developer`. It configures and extends StoreConnect POS, including outlets, registers, payments, fulfillment, layouts, views, actions, printing, sync and hardware.

**Is an assessment wanted, with no edits?** Pick `sc-theme-reviewer`. Its audit of a storefront or theme is read-only and runs in a separate context. The agent follows the `storeconnect-theme-review` skill, checks each finding against source and leaves everything unchanged.

Three of the agents deal with themes in different ways. Implementing templates and assets goes to `sc-theme-developer`, operations on theme data go to `sc-salesforce-manager`, and inspection goes to `sc-theme-reviewer`.